**Anthropic PBC and the disclosure of account records**

Anthropic PBC, the company behind Claude, discloses account records solely in accordance with its Terms of Service and applicable law. Those two authorities are the only basis on which it releases such records. A law enforcement agent who is authorized to gather evidence for an official investigation may ask Anthropic for records by email, and any disclosure in response follows the same Terms of Service and applicable law.